**How to validate tool input with Pydantic in a FastMCP server**

FastMCP, the high-level framework in the official MCP Python SDK, integrates Pydantic models to validate the input of MCP (Model Context Protocol) tools. These steps follow the `CreateUserInput` example in the Python guide of Anthropic's mcp-builder skill.

```python
class CreateUserInput(BaseModel):
    name: str = Field(..., description="User's full name", min_length=1, max_length=100)
    email: str = Field(..., description="User's email address", pattern=r'^[\w\.-]+@[\w\.-]+\.\w+$')
    age: int = Field(..., description="User's age", ge=0, le=150)

    @field_validator('email')
    @classmethod
    def validate_email(cls, v: str) -> str:
        if not v.strip():
            raise ValueError("Email cannot be empty")
        return v.lower()
```

1. Declare every parameter with `Field` and give it a `description`.
2. Decide on a default. All three parameters above have none, so they use `Field(...)`. For Optional parameters, the guide's other example model uses `default=None` or `default_factory=list`.
3. Add constraints suited to the type. Strings take `min_length` and `max_length` or a regex `pattern`, integers take `ge` and `le`, and lists take `max_items`.
4. Write a validator for custom checks. Put `@field_validator` with the field name first and `@classmethod` under it, since the guide says Pydantic v2 validators require `@classmethod`.
5. Add type hints to the validator method, which the guide also requires. In the example, `validate_email` takes and returns `str`, raises `ValueError` for an empty value and otherwise returns `v.lower()`.

For complete documentation of the MCP Python SDK, the guide tells Claude to load `https://raw.githubusercontent.com/modelcontextprotocol/python-sdk/main/README.md` with WebFetch.